Instructions handed to a new hire at a bike-rental startup say to "paste in the hostname and secret" before starting the containers that link their rentals MCP server to Claude. He doesn't know where either one lives.

In the manual Docker Compose flow for MCP tunnels on Claude Platform (research preview), which skips programmatic access, both come from the tunnel detail page in the Claude Console. The **Domain** is shown there in the form `abcd1234.tunnel.anthropic.com`. Clicking the eye icon beside **Token** fetches the tunnel token, and the copy icon copies it. Store the two values as shell variables:

```bash
export TUNNEL_DOMAIN=YOUR_TUNNEL_DOMAIN_HERE
export TUNNEL_TOKEN='eyJ...'
```

The certificate commands and the proxy config read `TUNNEL_DOMAIN`. The cloudflared container reads `TUNNEL_TOKEN` from the host environment, which has no default, so a fresh shell or a reboot requires exporting it again.